**Q: If a skill built with Anthropic's Small Business plugin is missing a figure, does it estimate? What other ground rules does it follow?**

It must never invent a number. Under the plugin's skill authoring reference, missing data is reported as missing, by name, because owners forward these outputs to banks and accountants.

Every built skill also inherits rules about how it communicates. It writes in the owner's vocabulary and avoids accounting or marketing register. It offers one preferred path plus an escape hatch, and does not offer three options. It names the specific record as well: the reference calls "Some discrepancies" unusable and gives "USD 412 on the Continental file, line 34" as the actionable version.